**Q: A colleague put "fable" in a model string and I thought it was a typo. Is that a real Claude model family?**

Fable is real, and the `model` parameter of the Claude Messages API lists three values for it. `claude-fable-5-2` is built for the most ambitious work in coding, enterprise workflows and the sciences. Anthropic describes `claude-fable-5-1` as frontier intelligence for ambitious tasks across coding, scientific discovery and enterprise workflows, and `claude-fable-5` as the next generation of intelligence for the hardest knowledge work and coding problems.

```json
{
  "model": "claude-fable-5-2",
  "max_tokens": 1024,
  "messages": [{"role": "user", "content": "Hello, Claude"}]
}
```